**Q: I've been copying Zoom Rooms scopes out of the Zoom plugin's reference and most come in `:admin` and `:master` pairs. I assume the background image library endpoints have a `:master` version too, like the signage ones?**

They don't. In the Zoom plugin's granular OAuth scopes reference (anthropics/knowledge-work-plugins), the Zoom Rooms Content table splits along product lines. Each Digital Signage endpoint appears twice, once with an `:admin` scope and once with a `:master` scope. Each Zoom Rooms background image library endpoint appears only with an `:admin` scope. Compare two rows:

```
Add a digital signage URL
  zoom_rooms:write:digital_signage_library_contents:admin
  zoom_rooms:write:digital_signage_library_contents:master

Add Zoom Rooms background image library content
  zoom_rooms:write:background_library_content:admin
```

The admin-only listing holds for background library content and for background library folders alike.